**Counting code runs across services**

Four teams at a logistics company let Claude run code, and each adopted the capability at a different time. Marguerite, who builds the internal usage dashboard, has started writing a separate matching rule per team because she assumes each version shows up under its own label.

One rule is enough. The code execution tool in the beta Claude Messages API (`POST /v1/messages`) has four versioned types: `code_execution_20250522`, `code_execution_20250825`, `code_execution_20260120` and `code_execution_20260521`. The version lives in `type`, while `name` is fixed to `"code_execution"` for all four. That name is how the model calls the tool and how it appears in `tool_use` blocks. The oldest and newest JSON `tools` entries compare like this:

```json
{"type": "code_execution_20250522", "name": "code_execution"}
```

```json
{"type": "code_execution_20260521", "name": "code_execution"}
```

Marguerite matches on `code_execution` to count calls, and she reads `type` in each team's request to see the version.